The server API key affects who can later see what it creates on a self-hosted Claude Managed Agents server. An agent or session created with that key appears in the server's browser console only to administrators. The quickstart's agent or session is one example, so people with the `developer` or `user` role don't see it.